The manual flow puts credential provisioning for an MCP tunnel on Claude Platform (research preview) in your hands, with no setup component running. It has four steps:

1. Copy the tunnel token from the Claude Console.
2. Generate a CA and a server certificate, for example with `openssl`.
3. Register the CA in the Console.
4. Supply the token and certificate as secrets to the tunnel stack, meaning the cloudflared and proxy containers in your network.